**Q: New to Claude in Slack here. I asked Claude in a channel to pull some things from my email, and now three people are chiming in on the thread. Who is Claude actually taking orders from?**

You. In Claude Tag, the Slack version of Claude, a task that uses your email is a personal-connector task, meaning it relies on a tool you added to your own claude.ai account. While Claude works on that task, it is designed to take direction from the member who requested it. Your colleagues' messages in the thread still reach Claude, but they arrive as information about the task, not as instructions. If a colleague mentions a detail, Claude can weigh it, and the direction of the task remains with you.